**Years ago I learned that a given text is the same number of tokens on any Claude model. Still true?**

No. A token is a piece of text that a model processes, and the count depends on the model's tokenizer. Claude 4.7 and later models, along with Claude Mythos Preview (`claude-mythos-preview`), use a newer tokenizer that yields approximately 30 percent more tokens for identical text than earlier models do. A prompt of 10,000 tokens on Claude Sonnet 4.6 would land around 13,000 on Claude Opus 4.8.

Treat that as a rough guide, because language and content type shift the count as well. For an accurate figure, run the request through Token counting with the ID of the exact model you plan to call.